**"Connection closed" in the MCP Inspector**

"Connection closed", appearing with no tool result, is what the MCP Inspector shows when the command that starts the MCP server contains a typo. The Inspector launches a local server from the command it is given, so check that command. In this example for a Python server, the part to review is `python path/to/server.py`:

```bash
npx @modelcontextprotocol/inspector python path/to/server.py
```